**IT says they've rolled out the local Microsoft 365 connector to our Claude Desktop on 3P, but nothing has asked me to log in. Where do I find it?**

Open the **Plugins** page in Claude Desktop and look under **From your organization**. The connector appears there once your organization's configuration has been deployed. Select **Add**, and that action starts the Microsoft sign-in.

You don't have to install anything, because the connector's server is part of the app and runs as a local process on your device. You also can't add the connector independently of your organization, since it activates only from managed configuration. If it's missing from **From your organization**, ask IT whether the configuration has been deployed to you.